# Style note: quotation marks around numbers in Managed Agents JSON

Some numeric values in Claude Managed Agents (beta) request bodies are JSON strings and some are JSON numbers. The cases below are the ones to memorize.

**Quoted: a custom skill's version.** Every entry in the `skills` array of a CreateAgent body has a `type` and a `skill_id`. An Anthropic skill can be as short as `{"type": "anthropic", "skill_id": "xlsx"}`. A custom skill writes its version as a string:

```json
{ "type": "custom", "skill_id": "skill_abc123", "version": "1" }
```

**Unquoted: a predefined agent's version.** Inside the agent's `multiagent` object, a `predefined_agents` list can hold `{"type": "agent", "id": "agent_def456", "version": 4}`. Here the 4 has no quotation marks, and the whole `version` key is optional. The same list also accepts a string ID like `"agent_abc123"` and `{"type": "self"}`, in any mixture.

**Absent: the version in a session's shorthand.** CreateSession accepts `"agent": "agent_abc123"`, which carries no version at all and means the latest one. To name a particular version, send the object `{type: "agent", id, version}`.

**Quoted, and in cents: a session budget.** A spending limit on CreateSession is a `budget` of type `limit`:

```json
{
  "budget": {
    "type": "limit",
    "max_list_cost": { "amount": "2500", "currency": "USD" }
  }
}
```

The `amount` is an integer string in minor units, so this cap is $25.00 and not $2,500. A $5 cap is `"500"`. USD is the only currency. Set the budget at creation, because a later session update can change or remove it but cannot add one.